**Which algorithm does a new Sign in with Claude app use for ID tokens?**

*I assumed RS256 was the default, so I configured my verifier for it and never touched anything in the Claude Console. Was that right?*

No, the default is ES256. For Sign in with Claude (in beta), Anthropic signs your app's ID tokens with ES256, and it keeps doing so until you switch that app to RS256 in the Claude Console. An app whose setting was never changed therefore receives ES256 tokens, and a verifier that expects RS256 won't match them. If your verifier can handle ES256, set it to ES256. If it can't, switch the app to RS256 in the Console.